**The `thinking` parameter in the beta Messages API**

`thinking` is the body parameter of the beta Messages API (`POST /v1/messages`) on Claude Platform that configures Claude's thinking. It takes an object whose `type` selects one of four configurations: `enabled`, `disabled`, `between_tools` or `adaptive`. Not every model accepts all four. The set of accepted `type` values depends on the model, and so does the behavior when a request leaves `thinking` out.

```json
"thinking": {"type": "adaptive"}
```